**Q: I assumed listing `"Read"` in `allowedTools` just made the tool available. Now the TypeScript Claude Agent SDK warns `canUseTool will not be invoked for:` and names it. Why?**

An `allowedTools` entry is an allow rule, so it approves calls in advance. An entry that is only a tool name, such as `"Read"`, lets calls be approved without reaching your `canUseTool` approval callback. The `CLAUDE_SDK_CAN_USE_TOOL_SHADOWED` warning lists each such entry after `canUseTool will not be invoked for:`.

To clear the warning, remove each listed entry from `allowedTools`. In `default` mode, calls that need approval then reach your callback, unless another allow rule matches them. Claude can still call a tool in the session that you omit from both `allowedTools` and `disallowedTools`.